**Risk detection page loads, but every check fails instantly**

*Self-hosted Claude Managed Agents. The Risk detection page is visible, so I assume my setup is supported. Why does each check die right away?*

A visible page doesn't prove support. Look at `inference.provider` in your server settings. When it is `gateway`, the **Risk detection** page still appears, yet every check fails immediately.

Risk detection, the feature that reviews agent sessions and flags risky ones, is also unavailable in three other setups:

- You use your own authorization service.
- The server is set up for several tenants.
- The server is set up to reject calls that have no workspace.

The providers that it works with are the Claude API, Amazon Bedrock, Claude Models on Google Cloud (Google managed), and Microsoft Foundry.